Inheriting a Ruby script that tags photos for a birdwatching club, a developer finds no secret anywhere in the code, yet the script talks to Claude Managed Agents without trouble. He wants to know where its credentials come from before he leaves it running.

The script builds its client with no arguments:

```ruby
require "anthropic"

client = Anthropic::Client.new
```

In the Anthropic Ruby SDK, this form resolves credentials from the environment. It can find them in three places: the `ANTHROPIC_API_KEY` variable, the `ANTHROPIC_AUTH_TOKEN` variable, or a profile created by `ant auth login`.

If the previous maintainer signed in with `ant auth login`, one limit matters for a script that is left running. Through at least gem version 2.22.0, the Ruby client never renews an `ant auth login` sign-in, so he cannot count on the client to refresh it.